What began as two shortcuts has grown into a crowded Claude Code plugin, and Diego, who maintains it for a logistics company, can no longer tell where new pieces belong. He wants tested ways to arrange things as the plugin keeps growing.

The plugin-structure skill in the plugin-dev toolkit (anthropics/claude-plugins-official) has a reference file for this, component-patterns.md, devoted to advanced organization patterns. Components here are the parts of a plugin, such as commands, agents, skills and hooks. The file covers:

- the component lifecycle, namely discovery and activation
- organization patterns for commands, agents, skills, hooks and scripts, each treated separately
- cross-component patterns
- best practices for scalability

Diego can read the pattern for each kind of component he has, use the cross-component patterns where his pieces work together, and consult the scalability practices for future growth.